A ski resort's lift-status chatbot is being built on Claude Haiku 5.5. Its developer drafts a settings screen with two choices for reasoning, "automatic" and "fixed number of tokens", and asks which Claude API values to map them to.

Only the first choice exists. Claude Haiku 5.5 has a single thinking mode, adaptive thinking, which works without a fixed token budget, and it is on by default. A request needs no `thinking` field to get it. The second choice would correspond to `budget_tokens`, and Claude Haiku 5.5 rejects that parameter with a 400. The developer removes the fixed-number option and keeps the TypeScript request plain:

```typescript
const response = await client.messages.create({
  model: MODEL_ID, // Claude Haiku 5.5: adaptive thinking is already on
  max_tokens: 16000,
  messages: [{ role: "user", content: "Which lifts get me from the village to the north bowl?" }],
});
```